**Analysts upload packed dashboards and blueprints to our app, and Claude Sonnet 5.5 only gets the image plus a question. What are we missing?**

A tool for working on the image. For dense charts and technical drawings, give Claude Sonnet 5.5 a way to crop the picture, zoom into it, or run code on it. With such a tool, it reads these inputs markedly more accurately. Anthropic's crop tool recipe has a working tool definition to start from: https://platform.claude.com/cookbook/multimodal-crop-tool

Check your effort setting too, which is the main control for how much the model thinks. The chart screenshots gain from the tool at every effort level, but the blueprints, being technical drawings, gain only from `high` upward.